**Q: If I ask for more text than max_tokens allows, Claude will just wrap things up early so it fits, won't it?**

Don't count on that, because the response can cut off partway. The `max_tokens` parameter in a Claude API request limits the length of a single response, and output stops when it reaches the limit.

The Claude Cookbook notebook on sampling past max tokens, published May 8, 2024, shows this with the legacy model Claude Haiku 4.5 (`claude-haiku-4-5`). It set `max_tokens=4096` and asked for five stories of at least 1000 words each, every one about a different animal. The reply ended mid-sentence in the fifth story, on the words "causing the rest of the flock". Printing `message.stop_reason` in Python for that response showed `max_tokens`.